A greenhouse-monitoring dashboard has a helper function that hands Claude links to sensor reports. Plain links get read without trouble, while links carrying a password in the address are never retrieved, even though they came back from the same function.

Claude Platform's web fetch tool, which retrieves webpages and PDFs, applies a credential check that explains the difference. Claude cannot fetch a URL that appears to contain a credential, such as an API key or a password, unless that credential appears in the system prompt or in the text of a user message. A client-side tool result, like the helper's output, normally counts as a valid origin for a URL, but it does not satisfy the credential condition.

The developer can return links with no credential in them, or place the credential in the system prompt or user message text. Exfiltration risk remains wherever untrusted input meets sensitive data.